A US sales director reading a draft offer for a hire in Germany sees no sentence allowing the company to dismiss without cause or notice, and asks the legal team to paste one in for safety. The hiring-review skill in Anthropic's employment-legal plugin (GitHub repository anthropics/claude-for-legal) rules that suggestion out. Its instruction to Claude reads: "Never recommend adding at-will language to a non-US offer letter."

The skill gives three reasons. At-will language, which says either party can terminate without cause or notice, is legally meaningless outside the US. It can conflict with mandatory statutory terms. It also signals to the employee's lawyer that the employer didn't understand the jurisdiction. For the German letter, Claude is told to check the notice period, required written particulars, probation terms and mandatory clauses instead.